Kiosks in a garden center ask Claude for short plant-care tips, and a shopper will not stand in the aisle for long. The Java developer has wrapped each call in a home-made watchdog thread that gives up after half a minute.

The Anthropic Java SDK has that limit built in. Left unchanged, a non-streaming request times out after 10 minutes. The `timeout` method on the client builder swaps in a different default for all method calls made with that client, so the watchdog can be deleted.

```java
import com.anthropic.client.AnthropicClient;
import com.anthropic.client.okhttp.AnthropicOkHttpClient;
import java.time.Duration;

AnthropicClient client = AnthropicOkHttpClient.builder()
    .fromEnv()
    .timeout(Duration.ofSeconds(30))
    .build();
```

Two related behaviors matter for the kiosk. Timeouts are among the errors that the SDK retries, up to two times by default, and a whole-request timeout like this one also ends any stream that runs longer than 30 seconds.